Keeping earlier files available while also using Skills requires a hand-written Claude API loop to send both the code execution container's ID and its skills on later requests, including those that resume a `pause_turn` response. A plain ID string is the form for loops without Skills. Loops with Skills put the last received `container.id` under an `"id"` key and the skills under a `"skills"` key, which in Python reads `container={"id": <id>, "skills": [...]}`.